**If Claude has no fast capacity left, my request just quietly gets served at normal speed, right?**

No, it fails with an error. On a model that supports fast mode, such as Claude Opus 5.5, a Messages API request with `speed: "fast"` that runs at fast speed reports `usage.speed` as `"fast"`. If the request exceeds fast mode's rate limits, its ramp limits, or available capacity, the API returns a `429` or `529` error.

Ramp limits surprise people: after a sharp increase in fast mode usage, a `429` can arrive even while you're under your fast mode rate limit. Handle both status codes. If you want a standard-speed answer after a rate limit error, your code has to catch the error and resend the request without `speed: "fast"`.